`strictPluginOnlyCustomization` is a Claude Code managed setting whose array lists the customization surfaces to lock, from `"skills"`, `"agents"`, `"hooks"`, and `"mcp"`. When the array holds a surface name that Claude Code doesn't recognize, Claude Code ignores that name and doesn't fail the settings file. Administrators can therefore add a new surface name to the array before every client in the organization has updated.